**Q: Was there any case in the run1-toml comparison where neither TypeScript translation got it right?**

Yes, the case of leading control characters. The run1-toml difference report, in Anthropic's code-migration-kit-with-claude-code repository, ruled it "both wrong." In Python toml 0.10.2, `_dump_str('\x01')` raises IndexError. Translation A, the rulebook-based port, silently returned `"01xundefined"`, because JavaScript's out-of-bounds `parts[1]` yields `undefined`, which was concatenated into the string. A thereby failed its own standard of throwing where Python throws. Translation B, the scratch baseline, returned valid output and so intentionally diverged from the parity baseline.

The rulebook had no rule covering Python's IndexError-raising index access versus JavaScript's silent `undefined`. That gap let A's defect pass tsc unflagged, and the report addressed it as Amendment 2.